**`Grep` tool in the TypeScript Agent SDK**

`Grep` is a search tool built on ripgrep, with regex support. In `GrepInput`, only `pattern` is required. `output_mode` accepts `"content"`, `"files_with_matches"` or `"count"`. The `"-o"` flag prints only the matched parts of each line and requires `output_mode: "content"`.

```typescript
type GrepInput = {
  pattern: string;
  path?: string;
  glob?: string;
  type?: string;
  output_mode?: "content" | "files_with_matches" | "count";
  "-i"?: boolean;
  "-o"?: boolean;
  "-n"?: boolean;
  "-B"?: number;
  "-A"?: number;
  "-C"?: number;
  context?: number;
  head_limit?: number;
  offset?: number;
  multiline?: boolean;
};
```